An esports league runs its match-result parser against several Claude models to compare them. Every request insists on a call to the score-recording function. The Claude Haiku 5.5 runs succeed, while whole columns of the comparison sheet show only HTTP 400.

The cause is forced tool use, meaning a `tool_choice` of type `any` (call one of the tools) or `tool` (call a named one). Eight models refuse both types with a 400 error:

* Claude Sonnet 5.6 and Claude Sonnet 5.5
* Claude Opus 5.6 and Claude Opus 5.5
* Claude Mythos 5.2 and Claude Mythos 5.1
* Claude Fable 5.2 and Claude Fable 5.1

To include them in the comparison, the league leaves `tool_choice` at `auto` for those models and says in the prompt when to record a score. Any of the eight might still reply without a call, so the harness looks for a `tool_use` block.